A founder is about to launch a meal-planning app and has never studied what people type into search engines. She has a few broad themes, notes on how early customers describe their trouble with dinner, and an export of the queries that reached her own site.

That starting point matches `keyword-discovery`, one of the skills in Automations.app's Keyword Research Skills plugin in the Claude marketplace. Per the listing, the skill finds keyword ideas from four kinds of input: seed topics, customer language, first-party query exports and authorized keyword data. Her themes are seed topics, her notes are customer language, and her site's export is a first-party query export, so she already holds three of the four. Automations.app says to use the skill when starting research for a market or product, which is where she stands.